To find out in code whether a Claude model supports a capability, query the Claude Platform Models API. The response includes a `capabilities` object for each model that is available, alongside the token fields `max_input_tokens` and `max_tokens`. A developer who lets users pick among models, for example, can read this information at run time.